Support for the `output-300k-2026-03-24` beta header covers nine models on the Message Batches API, where it allows up to 300k output tokens.

- Sonnet: Claude Sonnet 5.5, Claude Sonnet 5, Claude Sonnet 4.6
- Haiku: Claude Haiku 5.5
- Opus: Claude Opus 5.5, Claude Opus 5, Claude Opus 4.8, Claude Opus 4.7, Claude Opus 4.6

The 300k figure is a batch limit and is separate from the max output of the synchronous Messages API.